All that a surveying firm wants is to encrypt one workspace with its own AWS KMS key. The workspace hosts an internal field-notes summarizer on Claude Platform on AWS, the organization has access to a safeguards beta, and the developer asks what else the key sets in motion.

Attaching a customer-managed key to a workspace turns on Access Transparency for it. Access Transparency records Anthropic personnel access to the data that it covers, and it can't be turned off once it's on. On Claude Platform on AWS it is enabled one workspace at a time, by either of two actions: attaching a customer-managed key, or turning on Enterprise Frontier Safeguards (EFS, in beta) for the workspace. The key attachment is itself permanent. Different Access Transparency rules apply in an organization that carries customers' traffic for a company offering EFS to its customers.